Owning an eval does not clear every cost-for-intelligence change in a Claude API project. A developer might want to change the effort setting in an agent loop that the eval never runs; that change is held as needing an eval, exactly as though the project had none. The reason is that an eval's coverage extends only to the traffic class it exercises, a traffic class being one distinct workload such as an interactive path or a nightly job.